NVIDIA OpenShell enforces rules on what an agent can reach, and it does so from outside the agent. The rules cover four things: tools, files, network connections, and data. Anthropic gave this description in its Sep 28, 2026 Claude changelog entry, which announced that OpenShell can serve as the runtime for self-hosted sandboxes in Claude Managed Agents, in public beta.